Idle background shell commands in Claude Code became subject to automatic reaping under memory pressure with release 2.1.193, published June 25, 2026. Users did not have to opt in to get this behavior. A person who wants Claude Code to leave those idle background commands alone when memory is under pressure can turn the reaping off by setting `CLAUDE_CODE_DISABLE_BG_SHELL_PRESSURE_REAP=1`.